**The GJSON path `content.#(type=="text").text`**

`content.#(type=="text").text` is a GJSON path that picks the text out of a Claude API message by looking for the content block whose `type` is `text`. Anthropic's `ant` CLI accepts it through `--transform`, its field-extraction option, and `-r` (`--raw-output`) prints the resulting string unquoted. Appended to an `ant messages create` command, the options look like this:

```sh
--transform 'content.#(type=="text").text' -r
```

Matching on type is the point of the path, since the first block in `content` can be a thinking block.